An inventory assistant for a hardware store chain has to check stock at forty branches. Its developer is about to hand-write a combined "check all branches" tool, because Claude API requests that call the single-branch tool forty times in a row feel slow. Each new kind of question would need another combined tool.

Programmatic tool calling, a server-side feature of the Claude API, fits this need. Claude composes the multiple tool calls into a script, and that script runs in the code execution container. With standard tool use, each branch lookup is a separate round trip in which the result enters Claude's context and Claude reasons before making the next call. With a script, the forty lookups are driven by running code, and Claude gets back only the final output, such as the branches that have the item.